**`client.beta.environments.work.poller()` in Python**

`client.beta.environments.work.poller()` yields claimed work items for a self-hosted Claude Managed Agents (beta) environment. The Python client is an `AsyncAnthropic` whose `auth_token` is the environment key from `ANTHROPIC_ENVIRONMENT_KEY`. Each item is a `BetaSelfHostedWork`, and your code launches a sandbox for it, here in a placeholder function.

```python
import asyncio
import os

from anthropic import AsyncAnthropic
from anthropic.types.beta.environments import BetaSelfHostedWork


async def launch_container(work: BetaSelfHostedWork) -> None:
    ...  # start a sandbox for this session


async def main() -> None:
    environment_key = os.environ["ANTHROPIC_ENVIRONMENT_KEY"]
    environment_id = os.environ["ANTHROPIC_ENVIRONMENT_ID"]
    async with AsyncAnthropic(auth_token=environment_key) as client:
        async for work in client.beta.environments.work.poller(
            environment_id=environment_id,
            environment_key=environment_key,
            auto_stop=False,
        ):
            await launch_container(work)


asyncio.run(main())
```